Process metrics can be monitored with the same harness as production metrics: when PR cycle time trips a drift rule, a Claude agent writes engineering leadership a report. Two other cases depend on a three-sigma (3σ) breach. A jump in post-deploy 5xx rate, with a deployment inside the window, leads the agent to trigger the rollback pipeline that already exists. A jump in CI test failure rate leads it to quarantine the flaky test or open a revert PR, leaving the decision to the review gate. All three are the control-band examples in Anthropic's AI-native SDLC playbook of August 2026.